Cecilia Ziniti is Co-founder and CEO of GC AI, a Claude-powered platform for in-house legal teams. In the Claude customer case study on GC AI, she described where the company is heading: "Our roadmap is focused on making the legal function operate at the speed of the business and driving more agency across all a company's legal needs." She then spelled out the implication: "That means proactive legal operations and more strategic impact."